Answering chat commands and noticing who joins or leaves are two jobs of the advanced bot in the Zoom plugin's Windows Meeting SDK guide. Both rely on event listeners, classes whose methods the SDK calls when events occur, attached with `SetEvent()`. The bot also announces itself to all attendees with a chat message:

```cpp
chatCtrl->SetEvent(new ChatCommandListener());
chatCtrl->SendChatTo(L"everyone", L"Bot is ready!");
participantsCtrl->SetEvent(new ParticipantsEventListener());
```

The `chatCtrl` pointer is an `IMeetingChatController`, and `participantsCtrl` is an `IMeetingParticipantsController`; both are obtained from `meetingService`.